A Claude Code mod, a plugin made of JavaScript or TypeScript event handlers, installs as a plugin from a marketplace. You give the plugin's name, an `@`, and the marketplace's name. For a plugin `token-chart` in a marketplace `your-org`, run this in a Claude Code session:

```
/plugin install token-chart@your-org
```

Or run this in your shell:

```
claude plugin install token-chart@your-org
```

A mod is code that runs with your permissions: it can read and write your files, start processes, and make network requests. Install mods only from authors and marketplaces you trust.